The inventory-planner skill, part of Anthropic's Small Business plugin, gives Claude a rule for numbering purchase orders (POs). If the business owner already has a numbering scheme, the new PO number follows it. Claude is told to ask the owner rather than start a new series of numbers. The rule is set out with the standard PO contents in the skill's `po_drafting.md` reference file.